**We're on Claude Enterprise. A model I expected isn't in my menu, and every new chat opens on the same model and effort level. Is something broken?**

Both symptoms may come from your administrator's configuration. On a Claude Enterprise plan, when a model or an effort level that you expect is missing from the model menu, your administrator may have turned it off for your role. An effort level is the setting for how much thinking Claude applies to a response.

The identical starting point can have a similar cause: your administrator may have configured new chats to begin on that model and effort level. That starting choice doesn't lock you in. You can still change both the model and the effort level within a chat by clicking the model name next to the send button.